**How a `hillclimb` round works**

The Claude API skill's `hillclimb` command, an automated search over a workload's configuration, proceeds in rounds. Each round proposes a single change and runs the full evaluation set. The change is kept only if two conditions hold: the number moved, and the mechanism predicted for the change appears in the usage data. After three consecutive rounds that bring nothing, the search ends and the winning configuration is confirmed on fresh runs.